`~/.claude/channels/discord/` is the directory where the Discord channel plugin for Claude Code keeps its state. It holds two files:

```
~/.claude/channels/discord/.env
~/.claude/channels/discord/access.json
```

The `.env` file stores `DISCORD_BOT_TOKEN`, and `access.json` stores the access policy. When `access.json` is absent, the defaults apply: `dmPolicy: "pairing"` and an empty allowlist. The directory might not exist if the plugin's server hasn't run yet, so the `/discord:configure` skill treats a missing file as "not configured" and not as an error.